Receiving a custom tool request from a Claude Managed Agents session does not by itself permit the application to run the tool. Some calls need a confirmation before execution, and some are denied, in which case they must be neither executed nor answered with a result. A PHP handler for `agent.custom_tool_use` events, working through the SDK's beta namespace, separates these cases by reading one field ahead of any other work. That field is `evaluated_permission`, where `ask` marks the confirm-first case and `deny` marks the call to leave alone.